`"messages": []` on a continue request is how a paused turn resumes in a Claude API message thread (beta). Use it when a response stops with `stop_reason: "pause_turn"`, and continue from that response's `id`. The API rejects a new `user` message while the turn is paused. If the resume returns a 404 error, replay the full conversation, paused response included, in a new create request. Requests that enable Resumable Messages (beta) follow other steps after a `max_tokens`, `server_timeout` or `pause_turn` stop.

```python
messages=[],
thread={"type": "continue", "previous_message_id": paused.id},
```

Here `paused` is the response that stopped.